# Two ways the Zoom plugin's Team Chat bot ends up posting a message

In the anthropics/knowledge-work-plugins repository, the Zoom plugin's use case "AI-Powered Team Chat Bot with LLM Integration" shows messages started by a person and messages started by a Zoom event. Chat history search illustrates the first kind, and a meeting notification illustrates the second.

| | Chat history search | Meeting notification |
|---|---|---|
| Trigger | A user types `/bot find messages about project alpha` | A `meeting.started` webhook event |
| Entry point | The zoom-team-chat skill receives the query | The route `app.post('/meeting-webhook', ...)` reads `event` and `payload` from `req.body` |
| Work done | The zoom-rest-api skill searches chat messages | The handler checks `event === 'meeting.started'` |
| Output | zoom-team-chat displays results with links | `sendChatbotMessage(channelJid, accountId, {...})` posts the notice |

The search is an example of skill chaining, where one skill hands work to another and then presents the outcome. The notification is labeled an advanced multi-skill integration. Its handler finishes with `res.status(200).send()`, and the message it sends has this body:

```javascript
body: [
  { type: 'message', text: `Meeting "${payload.object.topic}" has started!` },
  {
    type: 'actions',
    items: [
      { text: 'Join Now', value: `join_${payload.object.id}`, style: 'Primary' }
    ]
  }
]
```

A search gives the user links to follow, while the notification gives a "Join Now" button that carries the meeting's ID.

Both paths end in Team Chat, and the use case lists five Team Chat environment variables drawn from the zoom-team-chat skill: `ZOOM_CLIENT_ID`, `ZOOM_CLIENT_SECRET`, `ZOOM_BOT_JID`, `ZOOM_VERIFICATION_TOKEN` and `ZOOM_ACCOUNT_ID`.